An online tutoring company has eight agents on self-hosted Claude Managed Agents. Six help students with homework, and two are throwaway experiments. The administrator wants the six real ones reviewed for bad behavior and the experiments skipped.

Risk detection reviews agents' recent sessions for risks, and its setup lets the administrator exclude agents from the start. On a release that includes the feature, with the `admin` role and a server inference credential that can call `claude-haiku-5-5`, the steps in the console on the server are:

1. Select **Risk detection** and click **Turn on risk detection**.
2. Uncheck the two experimental agents, which leaves them out.
3. Click **Turn on for all agents**.

The last click starts the first check right away. That check sends recent session content to the company's inference provider, and the company pays for the calls.